Stateless workers, a regular schedule and tolerance for reading some of the same time range twice describe a common ingestion setup. A scheduled task that starts fresh on each run, and that is not harmed by replayed or overlapping ranges, is an example. For Anthropic's Compliance API Activity Feed, that profile points away from a persisted cursor and toward window polling with `created_at.gte` and `created_at.lt`.